**Device management policies for Claude Desktop**

Device management policies let IT teams control the Claude Desktop app, with a different channel on each operating system:

* **macOS**: MDM, through the `com.anthropic.claudefordesktop` preference domain, with tools like Jamf or Kandji
* **Windows**: group policy, through the registry at `SOFTWARE\Policies\Claude`
* **Linux**: a policy file

Among the available policies is one that enables or disables the Claude Code feature. Control over auto-updates is also available by policy on macOS and Windows.